Ten placeholders cover the kinds of tools a user can connect: `~~calendar`, `~~chat`, `~~competitive intelligence`, `~~design`, `~~email`, `~~knowledge base`, `~~meeting transcription`, `~~product analytics`, `~~project tracker` and `~~user feedback`. Every one of them names a connector category and refers to the tool the user connects for it. This set of ten belongs to the product-management plugin in Anthropic's knowledge-work-plugins repository on GitHub.